Wrap the enum before comparing: that rule applies when Java code checks whether a Claude Managed Agents tool call is waiting for a decision. `Optional.of(...)` goes around `BetaManagedAgentsAgentEvaluatedPermission.ASK`, and the wrapped value is what gets matched against the tool-use event's permission. The accessor on the other side of the comparison, in the beta API of the Anthropic Java SDK, is `evaluatedPermission()`.

```java
var call = event.asAgentMcpToolUse();

// Wrong: bare enum value
call.evaluatedPermission().equals(BetaManagedAgentsAgentEvaluatedPermission.ASK);

// Right: Optional
var ask = Optional.of(BetaManagedAgentsAgentEvaluatedPermission.ASK);
call.evaluatedPermission().equals(ask);
```